**Q: Which built-in Claude Agent SDK tools cover files, shell and web? Names, please.**

There are eight, in four groups:

- **File operations:** `Read` reads files, `Edit` modifies them, and `Write` creates them.
- **Search:** `Glob` finds files by pattern, and `Grep` searches file content with regex.
- **Execution:** `Bash` runs shell commands, scripts, and git operations.
- **Web:** `WebSearch` searches the web, and `WebFetch` fetches and parses pages.

The two search tools answer different questions. Use of `Glob` is about which files match a pattern, while `Grep` is about what the files contain. All eight are the same tools that power Claude Code, and the SDK also ships discovery and orchestration tools alongside them.